**A token provider is called more than once**

A token provider, in Workload Identity Federation for the Claude API, is code that gives the Anthropic SDK an identity token on request. Where the SDK's identity token option takes a provider (in Python, `identity_token_provider`), the SDK invokes it each time the Anthropic access token approaches expiry. An Okta provider should respond to every call with a fresh token. Caching one Okta token indefinitely is the pattern to avoid.